Key Findings, Negotiation Strategy and Next Steps are three of the parts in the output format of `/review-contract`, a skill in Anthropic's Legal Productivity Plugin. Key Findings holds the top 3-5 issues with severity flags. Negotiation Strategy gives the recommended approach, the priorities and the concession candidates. Next Steps lists specific actions to take. The template shows them with these placeholders:

```
## Key Findings

[Top 3-5 issues with severity flags]

## Negotiation Strategy

[Recommended approach, priorities, concession candidates]

## Next Steps

[Specific actions to take]
```